Parents using a youth soccer league's registration site rarely stick to one topic. A single message might report a failed payment, a wrong jersey size and a question about practice times. The developer's classifier, which sends tickets to `claude-haiku-5-5` on the Claude API, returns one intent per ticket, and it sometimes picks the jersey.

When a customer presents multiple issues in one interaction, Claude might have difficulty identifying the primary concern. The solution is to clarify in the prompt how intents are prioritized. The league's own ordering could look like this:

```text
When a ticket raises several issues, rank them in this order:
1. Payment failures
2. Team placement
3. Uniform orders
4. Schedule questions
Return the highest-ranked intent.
```

A stated priority helps Claude rank the intents it extracts and single out the primary concern, here the failed payment.